Leila, a patent attorney, mentioned her employer's name earlier in a conversation and then began setting up the `ip-legal` plugin. She has used Claude for months and assumes it will fill in her details from past chats.

The cold-start-interview skill in anthropics/claude-for-legal instructs otherwise. Setup builds a fresh professional profile from two inputs only: her typed answers and the documents she explicitly shares. The skill tells Claude not to read her personal Claude history, unrelated conversations or her home-directory CLAUDE.md file, and not to fill gaps from ambient context, prior sessions or user memory.

The employer's name is a different case because it surfaced in the current conversation. Claude asks before using it, and nothing personal enters the practice profile unless Leila types or approves it. To get a detail included, she types it, approves it when asked, or shares a document that contains it.